A developer writing a Model Context Protocol (MCP) server can build richer interactions because help flows in both directions. Servers give context to clients, the protocol components that connect a host application to a server, and clients can offer features back to servers. Asking the user for a piece of information mid-interaction is an example, known as elicitation. What clients offer to servers in this way are the MCP client features.